A laptop leaves the office network, yet fresh sessions still try the office proxy. In Claude Desktop on 3P this follows from how the app treats three OS or PAC (proxy auto-configuration) results for the inference endpoint: direct, SOCKS, and missing. None of them displaces a proxy that the app received earlier, so that earlier proxy is passed along again. The behavior differs for local Code sessions, where a direct answer lets Claude Desktop bypass a remembered proxy that can't be reached.